Before Claude is asked to invent test values for a prompt template, it is given three pieces of context: the template text, an explanation that "variables" are placeholders to be filled in later, and the names of those variables. The Claude Cookbook's Python notebook for generating synthetic test data marks these off with tags. The user's template goes between `<Prompt Template>` and `</Prompt Template>`, and the names go between `<variables>` and `</variables>`, one per line. For a customer support template with two variables, the name list reads:

```
<variables>
DOCUMENTS
QUESTION
</variables>
```